**When a Claude API stream goes quiet in Python**

Five minutes with no data is the point at which a started stream fails under the defaults of the Anthropic Python SDK. Changing the limit on the client has a side effect, because non-streaming requests get the new value too. To adjust only the streaming call, pass `timeout` to `with_options()`, using a number of seconds or `None` for no limit. This example allows 600 seconds.

```python
from anthropic import Anthropic

client = Anthropic()

stream = client.with_options(timeout=600.0).messages.create(
    max_tokens=1024,
    messages=[{"role": "user", "content": "Write a short story."}],
    model="claude-opus-5-6",
    stream=True,
)
```